An AI can run a complete research workflow and still lack a sense of what a good result is on difficult cases. A scientist can address that gap by going through the hardest cases personally and explaining the errors that the AI made. In Claude Academy's AI Fluency for Scientists (beta), this way of dividing the work is the role called "You calibrating the system".